**New commits on the branch don't reach your skill**

You referenced a skill by its GitHub address, perhaps a directory in Anthropic's open-source github.com/anthropics/skills repository, and the branch has since moved, yet your Claude API agent still has the earlier copy. This is expected. A URL shaped like `https://github.com/<owner>/<repo>/tree/<branch>/<dir>` is resolved to one commit, and the directory is downloaded and uploaded from there. Private repositories additionally require `GITHUB_TOKEN`. The pin holds across runs of `ant apply` (`ant` CLI 1.30.0 and later) until you add one flag:

```bash
ant apply --upgrade
```